Years of tinkering left a freight-pallet packing advisor with a fixed token allowance for the model's reasoning on every request. Bryn, who inherited the code, is upgrading to a newer Claude model and doesn't know whether to carry the number over.

`/claude-api migrate` deals with this as one of its breaking parameter changes. It is a subcommand of the `claude-api` Agent Skill, which comes bundled with Claude Code and gives Claude current API reference material. It converts budget-based thinking to adaptive thinking:

```text
before: thinking: {type: "enabled", budget_tokens: N}
after:  thinking: {type: "adaptive"}
```

`N` stands for Bryn's old allowance, and the adaptive form has no `budget_tokens` value. To start, Bryn names a scope and target:

```text
/claude-api migrate this project to the latest Claude Opus model
```